The 325-second mark is one of two triggers for choosing the reference custom tool loop in a Claude Managed Agents Python client that real users depend on. The other trigger is approval: a tool call that can pause for an allow or a deny. If either condition can occur, build from the reference loop, an async pattern that reconnects, restarts and retries failed sends, and leave the simple streaming loop behind.